**Reach of stripping: every earlier thinking block, not just the newest**

Stripping isn't limited to the most recent piece of reasoning. When a user message that isn't a tool result is sent through the Claude API, it removes all thinking blocks earlier in the conversation, including any that Claude wrote ahead of a tool call. Models with this default are Claude Haiku 4.5 and, on platforms that still serve them, Claude Sonnet 4.5, Claude Opus 4.1, Claude Opus 4 and Claude Sonnet 4. Interleaved thinking places blocks between tool calls, so a strip there can invalidate more of the prompt cache.